**The switch is on and the answer is still 401**

On his laptop, a developer is trying out a paint-color naming toy that calls Claude from a browser tab. He has enabled browser support in the Anthropic TypeScript SDK, checked the key for typos twice, and still gets a 401 error on each request.

```typescript
const client = new Anthropic({
  dangerouslyAllowBrowser: true
});
```

A typo is not the only possible cause. `dangerouslyAllowBrowser: true` lifts the SDK's own default block on browsers, but certain organization and workspace settings still reject browser requests with a 401. Zero data retention (ZDR) is one such setting. His next step is to find out which settings apply to the organization and workspace behind the key. Moving the Claude API call to his own back end is the recommended design anyway, because anyone who opens a webpage can copy a credential from its code.